Removing or editing the Claude API's beta advisor tool invalidates any thinking blocks in the message history, yet the conversation can go on if the API is told to discard them. A single request with the instruction isn't enough, since it belongs on the request carrying the change and on all subsequent ones. Send the `thinking-binding-controls-2026-08-01` beta header, which this beta control needs, and give `thinking.block_binding.prefix_mismatch_behavior` the value `"drop_block"`.